**Q: I've always assumed tool names in MCP ignore capitalization, so `getUser` and `getuser` would be the same tool. Right?**

No, they are different names. SEP-986, the Final-status Model Context Protocol (MCP) proposal that specified a format for tool names (created 2025-07-16), states that tool names are case-sensitive. Both uppercase and lowercase ASCII letters are allowed, and the casing counts: `getUser` and `getuser` do not match, just as `DATA_EXPORT_v2` differs from the same name written in lowercase. Use the exact capitalization a tool was given whenever you refer to it. Keep in mind that SEP-986 is a historical record of the accepted design; the current MCP specification and its changelog are where the authoritative requirements live.